**Do the cache markers need to go on individual blocks?**

One question settles the choice between the Claude API's two prompt caching methods: does this application need fine-grained control over specific content blocks? For a developer who answers no, block-by-block annotation is unnecessary effort, and passing `cache_control={"type": "ephemeral"}` once at the top level of `client.messages.create` is the recommended path, known as automatic caching. A developer who answers yes writes `"cache_control": {"type": "ephemeral"}` inside the chosen blocks instead. That second technique, reserved for cases that call for precise placement, is manual cache control.